Sometimes a developer wants Claude to consult Anthropic's API reference right away, in a fresh project where no Anthropic SDK has been imported yet. Typing a single command does that, provided the `claude-api` Agent Skill is installed in the environment being used. A subcommand such as `managed-agents-onboard` may follow the command, a request in plain language may follow it, or nothing at all. The command is:

```text
/claude-api
```